A fraud analyst at a payments startup wants an AI agent to look up past transactions in her team's database by running commands itself, on a machine the team controls. She needs a container that already has the database driver installed.

The anthropics/claude-cookbooks repository has one in `managed_agents/mongodb_on_cma/self_hosted_sandbox/`. It is the Docker image behind Path B of the MongoDB Atlas cookbook for Claude Managed Agents. The image bundles `python3` and `pymongo`, the Python driver for MongoDB, so the agent can query MongoDB from its `bash` tool. It sits in the cookbooks repository because that notebook depends on it.

If her team later wants a sandbox unrelated to MongoDB, the general-purpose self-hosted sandbox demos are elsewhere: in the claude-quickstarts repository under `managed-agents/self-hosted-sandboxes`, covering Docker and five cloud providers.